When you review a long history of tool calls from the Claude Managed Agents beta, the oldest records may state an outcome but not the policy that caused it. Two mappings fill the gap. Where such an event has `evaluated_permission` equal to `"ask"`, the policy was `always_ask`; where it equals `"allow"`, treat the policy as `always_allow`. These events predate the introduction of the `evaluation` field, which carries the policy name on later events.